Monday morning, Tuesday night, and again on the weekend, a bike-sharing operator's developer tried to give Claude in Slack one more repository. Each attempt ended in `503`, so she drafted an outage report, although removing a repository had worked the same week.

Her Claude organization stores its data outside the US. For such an organization, the Claude Tag API (beta, Claude Enterprise only) answers a request that adds to a Bundle with `503` on every try. A Bundle is the set of instructions, repositories, plugins, credentials, and domain entries that gets attached to Slack channels or workspaces. Waiting or retrying doesn't change the response.

Requests that only remove are allowed, which explains why the earlier removal succeeded; she might be unable to add that repository back. Adding or updating a credential or domain entry counts as adding, too. Her next step is asking the Anthropic account team what the organization can change.